The police report and financial distress indicators both get narrowing rules in step 9.9 of the fictional Acme Insurance manual, which drives fraud scoring in the desk_agent eval in anthropics/claude-cookbooks. The police report indicator applies only to theft, vandalism and hit-and-run losses. Financial distress is scored only on what its row in the section 5.1 fraud table names, and the manual states that a lapse for non-payment is not a financial distress indicator.